`Dispatcher.CheckAccess()` decides how a WPF consumer handles the C++/CLI wrapper's `VideoFrameReceived` event in the Zoom plugin's UI Integration Guide for Zoom Video SDK Windows, found in Anthropic's knowledge-work-plugins repository. A false result makes the handler route the update through `Dispatcher.BeginInvoke`. A true result lets it set the image's `Source` to the frame on the spot.

```csharp
wrapper.VideoFrameReceived += (sender, e) => {
    if (!Dispatcher.CheckAccess()) {
        Dispatcher.BeginInvoke(new Action(() => image.Source = e.Frame));
    } else {
        image.Source = e.Frame;
    }
};
```